**Q: Federation issuers on Anthropic's API: what are the paths for create, list and fetch?**

Anthropic's beta Organization API has three endpoints for these jobs. In order, they are Create Federation Issuer, List Federation Issuers and Get Federation Issuer:

```
POST /v1/organizations/federation_issuers
GET /v1/organizations/federation_issuers
GET /v1/organizations/federation_issuers/{federation_issuer_id}
```

Creating and listing share one path and differ by method, while fetching a single issuer adds its ID to the path. All three require an OAuth access token with the `org:admin` scope, and Admin API keys are not accepted. That token comes from `ant auth login --scope org:admin` or from a workload identity federation rule.